Moody's Credit MCP shows 15 tools on its Claude marketplace listing. Their exact names, in listed order, are:

```
findEntity
getEntityPeers
getEntityCreditOpinionSummary
getEntityCreditUpgradeDowngradeFactors
getEntitySectorOutlook
searchAllDocuments
getEntityCountryProfile
searchEntityEarningsCall
getEntityRatings
searchEntityDocuments
getEntityCreditOpinionOutlook
getEntitySwot
getEntityEsg
getEntityScorecard
searchNews
```

The names are written in camel case, and each begins with `find`, `get` or `search`. The listing gives the tools by name only, without parameters.